**The 100 MB export limit before Claude Desktop 6.6395.0**

Claude Desktop versions before 6.6395.0 apply a 100 MB limit when a user of Claude Desktop on third-party (3P) exports data to a zip file for a new device. The export leaves out a project's files, a session's attached files, or a session's output files whenever that set totals more than 100 MB. Update the old device before you export to avoid this limit.